A Claude Code `PreToolUse` hook script receives JSON on standard input describing the pending tool call. The field `.tool_name` is the tool being called, such as `mcp__deploy-prod__release`, and `.tool_input` holds the inputs that Claude passes to it, such as `version` and `ticket`.

```bash
jq=/usr/bin/jq
input=$(cat)
tool=$("$jq" -r '.tool_name' <<<"$input")
version=$("$jq" -r '.tool_input.version' <<<"$input")
```

The script answers by printing a `hookSpecificOutput` object and exiting 0. That object has `hookEventName` set to `PreToolUse`, a `permissionDecision` of `allow`, `ask`, or `deny`, and a `permissionDecisionReason`.